**A stopped session that was resumed somewhere else**

If you resume a stopped Claude Code background session's conversation in a terminal, or a `claude -p` run on the machine has it open, a further attempt to open it through `claude attach` or agent view (the research-preview screen started with `claude agents`) is refused. Keep working in the process that holds the conversation, or retry after that process has exited or finished. The refusal for this case begins with `Can't open — this session is running in`.